**Organization settings > Connectors** is the page where an admin on a Claude Team or Enterprise plan manages connectors and desktop extensions. It's separate from **Organization settings > Capabilities**, which holds the network access controls for shell commands in Cowork tasks, such as **Allow network egress** and **Domain allowlist**. Those shell-command controls don't apply to desktop extensions, and generally not to connectors either, apart from plugin-added ones in some setups.